Removing voice mode or dictation audio shared with Anthropic from Claude for iOS or Android (Free, Pro, Max, or Ultra plan) can be done at different scales. For one conversation, deleting the chat also deletes whatever recording was kept from it. Deleting the whole Claude account removes all of them. To erase every shared recording with a dedicated control, across all organizations the person uses Claude in, the button to tap is "Delete shared recordings."